**We've moved the Claude desktop app onto our LLM gateway, and I assumed SSH sessions would simply be on. What do I need to make them work?**

With a gateway configuration in place, SSH sessions from the Claude desktop app are off by default. Two requirements apply:

* **Version**: you need Claude Desktop v1.40609.0 or later.
* **Allowed hosts**: you or your administrator must list the permitted hosts in the `sshHostAllowlist` key of the third-party inference configuration, which is where the app reads its gateway routing.

Listing hosts in `sshHostAllowlist` is what turns SSH sessions on. Check the gateway's address before connecting as well: the remote machine contacts the gateway itself, so one at `localhost` on your own computer won't work.